**Q: I pushed `otlpContentCapture` to our laptops with a blank value so it would list no content for Cowork's OpenTelemetry events. Is blank the right way to do that?**

No. Claude Desktop reads an empty string as if the key weren't set at all. To list no content, give the key an empty list, written as exactly two characters:

```
[]
```

`otlpContentCapture` is the managed configuration key that controls content capture for Cowork monitoring (Team and Enterprise plans) on a device. Deploy it with your device management tool to the managed configuration location for each operating system. It takes effect when Claude Desktop restarts, so a corrected value applies only after a restart.